**Should a script count on a variable that an earlier call set?**

It shouldn't, because a shell restart can happen at any moment. The opposite assumption fails too: a command can't expect a clean start, since an environment variable or a change of directory may carry over from the previous call, even one that another script made. Both effects come from the shell that a thread's scripts share in a cloud environment when async tools (beta) are on in Claude Managed Agents.